`ClaudeSDKClient` in the Python Claude Agent SDK can hold several turns in one session, and a later turn can see the tool results of an earlier turn without the source code being sent again. The April 2026 Claude Cookbook vulnerability detection agent relies on this for its threat model. The bootstrap turn reads the target with `Read`, and the interview turn, where the application owner's answers arrive, still has those results. The session opens as follows, where `tm_options` is a `ClaudeAgentOptions` object:

```python
async with ClaudeSDKClient(options=tm_options) as tm_agent:
    ...
```